# How to Fetch a Workspace's Rate Limits with curl, Filtered and Paged

These steps use the Claude API's List Workspace Rate Limits endpoint from a shell.

**1. Make the basic call.** Set `WORKSPACE_ID` to the workspace's ID and `ANTHROPIC_API_KEY` to your key, then run:

```bash
curl https://api.anthropic.com/v1/organizations/workspaces/$WORKSPACE_ID/rate_limits \
    -H 'anthropic-version: 2026-10-21' \
    -H "Authorization: Bearer $ANTHROPIC_API_KEY"
```

The `anthropic-version` header is optional. No `limit` is sent here, so all matching entries arrive in one page and `next_page` is `null`.

**2. Narrow the result to one kind of group.** Each entry describes one rate-limit group, and the optional `group_type` query parameter filters on the group's type. It takes one of six values: `batch`, `files`, `model_group`, `skills`, `token_count` or `web_search`.

**3. Cap the page size if you want smaller responses.** The optional `limit` parameter is the maximum number of items per page, and it accepts numbers from `1` to `1000`.

```bash
curl "https://api.anthropic.com/v1/organizations/workspaces/$WORKSPACE_ID/rate_limits?group_type=model_group&limit=20" \
    -H 'anthropic-version: 2026-10-21' \
    -H "Authorization: Bearer $ANTHROPIC_API_KEY"
```

**4. Follow the cursor.** When `limit` cuts the result short, the response's `next_page` field holds an opaque cursor. Send it back unchanged as the `page` parameter. Below, `NEXT_PAGE` holds that cursor, and curl encodes it into the query string:

```bash
curl -G "https://api.anthropic.com/v1/organizations/workspaces/$WORKSPACE_ID/rate_limits?group_type=model_group&limit=20" \
    --data-urlencode "page=$NEXT_PAGE" \
    -H 'anthropic-version: 2026-10-21' \
    -H "Authorization: Bearer $ANTHROPIC_API_KEY"
```

**5. Stop at `null`.** Repeat the previous step with each new cursor. A `next_page` of `null` means that no entries remain beyond the response you are holding.